An administrator at a holding company pulls one spending report across its five child organizations and finds that only four appear. The missing one has HIPAA readiness enabled.

That result is expected from the Claude API's beta Get Cost By Dimension endpoint, `GET /v1/organizations/analytics/cost`. The endpoint is not available to organizations with HIPAA readiness enabled, and the restriction shows up in three ways:

- When such an organization calls the endpoint itself, the request returns a 400 error.
- When a parent organization reports across its child organizations, the children with HIPAA readiness enabled are left out of the report.
- When a parent has child organizations and all of them have HIPAA readiness enabled, the request returns a 400 error.

The administrator's report succeeded because four children remain eligible, and its totals cover only those four.